**Q: I'm a bit nervous about AI-written emails sounding nothing like me. How does lead-triage handle follow-ups if it has never seen my writing?**

A: The lead-triage skill in Anthropic's small-business plugin first asks, *"Draft follow-ups for any of these?"* On a yes, Claude writes one email per selected lead in the owner's voice, based on the shared voice profile. If no profile exists yet, Claude is told to ask for three emails you were happy with. Should you decline, it drafts plain and neutral text and says the drafts are un-voiced. The skill's rule is "Never invent a personality."

Drafts are shown, not sent. If Mail is unavailable, Claude hands over each subject and body in chat for you to paste, which the skill counts as a complete outcome.